Yesterday the lesson-plan generator worked. Today, in a freshly opened terminal, Farid's script for a driving school can't authenticate to the Claude API, and he is tempted to paste his key straight into the code.

The Anthropic SDK and the `ant` CLI, the command-line tool for the Claude API, both read an environment variable named `ANTHROPIC_API_KEY` automatically, so the key doesn't have to appear in the program. He sets it like this, with his own key as the value:

```bash
export ANTHROPIC_API_KEY="sk-ant-..."
```

This command sets the variable for the current shell session, which explains the symptom: Farid ran it in yesterday's terminal, and today's terminal is a new session. Running the export again gets him working. Setting the key for every new shell, or on Windows, takes a different setup from this one-line export.